Finding a model missing from the Claude Code picker at work, a contractor tries to reach it another way: a launch flag, then an environment variable, then an old conversation that was saved on it. None of them gets him there.

His organization has set `availableModels`, an allowlist in managed or policy settings, and it covers the main session model however that model is chosen. That means `/model`, the `--model` flag, the `ANTHROPIC_MODEL` environment variable, the `model` setting, `ANTHROPIC_DEFAULT_MODEL`, and the model restored when a session resumes.

Repointing an alias fails as well. `ANTHROPIC_DEFAULT_OPUS_MODEL`, `ANTHROPIC_DEFAULT_SONNET_MODEL`, `ANTHROPIC_DEFAULT_HAIKU_MODEL` and `ANTHROPIC_DEFAULT_FABLE_MODEL` cannot redirect an allowed alias such as `sonnet` to a model outside the list. Administrators set the list, so the model has to be added by one of them.